`CMA_GIT__MAX_SESSION_TRANSFER_BYTES` maps to `git.max_session_transfer_bytes`, the cap on how many bytes of Git traffic one self-hosted Claude Managed Agents server carries for a single session. Uploads and downloads are added together. The default is `8589934592` (8 GiB), a value of `0` removes the limit, and any other value must be at least `1048576`. Once the session reaches the cap, its next Git requests are refused with a `403`. Every time a sandbox picks up the session, the count goes back to zero.